# Where file management ends: secrets, sessions and uploads

The `ant apply` command in Anthropic's `ant` CLI (2.18.0 or later) keeps Claude Managed Agents definitions in version control. Its scope has a clear edge. Agents, environments, skills, memory stores, vaults and deployments are inside it. Credentials, uploaded files and sessions are outside and must be handled with other `ant` commands or an SDK.

Vaults straddle that edge. A vault holds credentials, yet its file describes only the container, with a `display_name` and optional `metadata`. Applying the file creates the vault, and editing it renames the vault. The credentials arrive by a different route, `ant beta:vaults:credentials create` or an SDK call, and `ant apply` neither reads them nor compares them. One operation does affect them indirectly: removing the vault with `--prune` archives it, and that purges its secrets.

References follow a related pattern. Managed files usually point to each other by a path relative to the file doing the naming, as when an agent lists `skills: [../skills/pr-summary]`. A resource that no file manages is named by its ID, for instance `env_01...`, and any value that is neither of these is sent as written. The `vault_ids` field breaks the path rule even for a vault the repo manages:

```markdown
---
# deployments/nightly.md (excerpt)
agent: ../agents/summarizer.md
environment_id: ../environments/cloud.yaml
vault_ids: [vlt_...]
---

Summarize yesterday's tickets.
```

Because that field takes `vlt_...` IDs only, setup has an order. Apply `vaults/team.yaml` first, look up the ID that `ant apply` recorded in `claude-lock.json`, paste it into the deployment file, and then apply the deployment.